Two properties are mandatory for any URL that an MCP (Model Context Protocol) client uses as its OAuth client_id: the scheme has to be "https", and the URL has to include a path. A bare origin such as `https://app.example.com` has no path component, while `https://app.example.com/oauth/client-metadata.json` has one. The client is also responsible for serving its metadata at that HTTPS address in line with the RFC requirements. These rules govern Client ID Metadata Documents in SEP-991, the proposal created 2025-07-07. Since it is a finalized historical record, later changes are found in the current specification.